# Wrong key, wrong network or wrong ID: comparing the symptoms

A request to the Claude Admin API for project tags, a beta feature (header `ce-project-tags-2026-10-09`), can have a valid body and still fail because of who sent it, where it came from or what it pointed at. Each of these mistakes has its own signature.

**The key.** Two key problems produce different statuses. An Admin API key for a parent organization can turn every request into a `404`; the key has to come from the organization holding the projects. A key missing the scope that the request needs gets a `403` with no error code.

**The network.** A `403` that does carry a code, `ip_not_in_allowed_range`, means that the sender's address falls outside the organization's IP allowlist. Resend from an allowed address. The presence or absence of `error.details.error_code` is what separates this case from a missing scope.

**The ID.** IDs also fail in two ways. When the API can't find the project or tag key, the answer is `404`, and the ID needs checking. When the ID lacks a prefix that the endpoint expects, the answer is `400` with no error code. The ID shown in a classic project's URL is an example. That code-less `400` has other causes as well: a malformed body or query parameter, or breaking the limit on tag keys in a request or tags on a project.

**Telling the two `404` cases apart.** List your tag keys using the identical key and headers. A `404` on that call means that the endpoints aren't available to the request, so correcting one ID won't help.